Marketing at a survey-analysis company called Tallyfield has sent three labels for the screen where clients agree to pay for their own AI usage: "Claude Surveys", "Tallyfield Official Claude", and "Tallyfield for Claude". The developer has to enter one.

The label is the name of the OAuth app registered in the Claude Console for Linked billing, the beta Claude API feature where customers pay through their own Claude organization. Customers read the name when they approve, so it should lead with the product's name, in the style of "Example Analytics for Claude".

Two restrictions apply. A name can't start with "Claude", "Anthropic", or a look-alike, which removes the first option. It also can't put "official" next to either word, which removes the second. "Tallyfield for Claude" meets both rules.